Owen's single giant prompt tries to sort incoming emails, research them and write replies all at once. He is unsure whether to split the job into fixed steps or let Claude decide what to do next, and he builds on Vertex AI.

That choice is the territory of "Agents and workflows", the last topic module in the Claude Academy course "Claude with Google Cloud's Vertex AI". Three lessons treat workflow patterns: parallelization workflows, chaining workflows and routing workflows. Two more turn to agents, under the titles Agents and tools and Environment inspection. The lesson closest to Owen's question is Workflows vs agents, which comes last, just before the module's quiz. He can read the pattern lessons first and use that comparison when deciding on his email design.